A senior associate has to sign off on an analysis of which parts of a new rule apply to a client's products. He won't approve conclusions that he cannot trace to an authority and check himself.

For this he adds the CoCounsel Legal (Thomson Reuters) connector in Claude Cowork. A connector lets Claude work directly with an outside tool, and this one lets Claude ground the applicability brief, the document stating which provisions apply and what to do about them, in authoritative content with citations he can verify. He chooses Connect for CoCounsel Legal, as he would for Google Drive or Microsoft 365, and he controls the permissions and access. Then he asks Claude to draft the brief against the product descriptions and current policies, and checks the citations on review.